**Opening and styling a comps sheet in the comps-analysis skill**

A comparable company analysis, or "comps" sheet, benchmarks a group of peer companies in a spreadsheet. The comps-analysis skill of the Market Researcher agent plugin, in Anthropic's anthropics/financial-services repository, tells Claude to begin every such sheet with a three-row header block:

```
Row 1: [ANALYSIS TITLE] - COMPARABLE COMPANY ANALYSIS
Row 2: [List of Companies with Tickers] • [Company 1 (TICK1)] • [Company 2 (TICK2)] • [Company 3 (TICK3)]
Row 3: As of [Period] | All figures in [USD Millions/Billions] except per-share amounts and ratios
```

The skill's reason is that a person opening the file learns at once what it is, when it was created and how to interpret its numbers.

Visual style is handled more loosely, because the skill marks its conventions as optional. The user's explicit formatting preferences rank first, formatting from any uploaded template files ranks second, and company or team style guides rank third. The skill's own defaults come last and apply only when no other guidance exists.

Those fallback defaults suggest Times New Roman, at 11pt for data cells and 12pt for headers. Bold is used for section headers, company names and statistic labels. Percentages and margins carry one decimal, as in 12.3% or 68.7%, and multiples also carry one decimal, as in 13.5x. Dollar amounts drop decimals and take a thousands separator, as in 69,632. The sheet has no borders, all metrics are center-aligned, and column widths and row heights are kept uniform so that the grid looks even. When a user supplies a template or asks for different formatting, Claude is told to follow that instead.